**The account switcher in Claude**

The menu behind your initials or name, in the lower left corner of the Claude screen, is where you switch accounts. It applies when your personal account (the one you signed up for yourself) and your organization account (from a Team or Enterprise plan) are tied to the same email address. In the menu, a blue checkmark marks the account you're currently using. Clicking the other account switches you to it and gives you access to its separate chats and projects.